# Exercise Set: Programmatic Tool Calling and Model Choice on the Claude API

**Exercise 1.** A Go service wants programmatic tool calling. Which code execution tool version is the oldest that qualifies, and how is it selected?

*Solution.* As of June 18, 2026, the minimum was `code_execution_20260120`. That version also added REPL state persistence (REPL stands for read-eval-print loop). It was selected through the tool's `type` field, shown here with other fields omitted, and needed no beta header:

```json
{"type": "code_execution_20260120"}
```

**Exercise 2.** Did the Go SDK support that version, and would a Ruby or C# rewrite lose it?

*Solution.* Seven SDKs added support on June 18, 2026: C#, Go, Java, PHP, Python, Ruby and TypeScript. All three languages in the question were included.

**Exercise 3.** The shortlist is Claude Opus 4.5, Claude Sonnet 4.6 and Claude Fable 5. Does the tool version rule any of them out?

*Solution.* It rules out none. `code_execution_20260120` was available on Claude Opus 4.5 and newer, Claude Sonnet 4.5 and newer, Claude Fable 5 and Claude Mythos 5. Access to Claude Fable 5, along with Claude Mythos 5, was restored on July 1, 2026.

**Exercise 4.** A teammate adds `claude-sonnet-5` and worries that its launch price was a short promotion. State its size limits and price history.

*Solution.* Claude Sonnet 5 launched on June 30, 2026 with a 1M token context window and a maximum output of 128k tokens. The introductory $2 / $10 USD per MTok (million tokens) was made the standard price on August 10, 2026.